**Q: I just installed the ip-legal plugin from claude-for-legal. How do I start an infringement triage, and do I need to know up front which kind of IP it is?**

Type `/ip-legal:infringement-triage` and follow it with a description of the facts and the right at issue. One of the skill's own examples reads:

```
/ip-legal:infringement-triage "former engineer took notes on our model architecture to a competitor — possible trade secret?"
```

Naming the right is optional, since the argument hint says you can give "just the facts and I'll ask which right". You can also run the command with no argument:

```
/ip-legal:infringement-triage
```

In that case the skill asks which right is involved and asks you for the facts.